With a decoded login token open in one window and a half-written config in the other, a developer at a solar-installation company wonders which token field goes where. The goal is company logins for the site-survey agents.

For single sign-on on a self-hosted Claude Managed Agents server, three fields of the `auth.issuers` entry line up with the token from the OpenID Connect (OIDC) identity provider:

- `issuer_url` has to equal the token's `iss` claim.
- `audiences` lists the values allowed in the `aud` claim, such as `api://cma-server`.
- `roles` maps a group to `admin`, `developer`, or `user`.

```yaml
issuer_url: https://login.example.com/oauth2/default
audiences: [api://cma-server]
roles:
  - group: cma-admins
    role: admin
  - group: "eng-*"
    role: developer
```

When several entries match, the highest role wins, so someone in both `cma-admins` and `eng-solar` is `admin`. These `roles` entries are unsafe with providers that use one issuer URL for all customers, such as Google and GitHub Actions.